**Which SDK version delivers `message_stop` on a cut stream?**

To count on a `message_stop` event after a stream breaks mid-message, an app needs Claude Code v2.1.290 or later, and the Claude Agent SDK supplies Claude Code as a bundled component. The two language packages are numbered differently, so the minimum depends on the one you use. In Python, the required Claude Code version is bundled from Agent SDK v0.2.164. In TypeScript, it is bundled from Agent SDK v0.3.290.